Showing that a patent's claims aren't new is the goal of invalidity work, and the search can be compressed, in Angel Wang's words, "into hours when you don't even need to be awake." During such an off-hours run, Claude interprets claims, generates search strategies, reviews candidate references, traces citation networks and tests documents against individual claim limitations. Attorneys then judge the cited analysis and advise the client. Wang is Partnerships Lead at Solve Intelligence, whose product runs these searches, as Anthropic's case study reports.